**Where does our reply go, and what are the other folders?**

*I've just joined as a reviewer for Enterprise Frontier Safeguards and see several prefixes in our S3 bucket. Which one do I write to?*

You write to `review-responses/`, which holds your team's response file for each Safety Case. The Case bucket for Enterprise Frontier Safeguards (beta on Claude Platform) has three more prefixes, all for reading:

- `review-cases/` has one Safety Case file per case, the JSON file asking your team to investigate a set of messages. Triage and reviewers read it.
- `review-notices/` has the Safety Notices that Anthropic writes as files, one file each. Triage and reviewers read it.
- `transcripts/flagged/` has a Transcript of each message in a Safety Case. Reviewers read it.